Priya, a freelance data journalist on a MacBook, wants a script to work freely with her local files but reach no host except GitHub. Anthropic Sandbox Runtime (srt), a tool that puts OS-level filesystem and network limits on a process without a container, has a macOS recipe for this. In `~/.srt-settings.json` she sets the top-level `default` to `"allow"`, sets `network.default` to `"deny"`, and names the permitted hosts in `allowedDomains`. She can still shield a folder with `denyWrite`:

```json
{
  "default": "allow",
  "network": {
    "default": "deny",
    "allowedDomains": ["github.com"],
    "deniedDomains": []
  },
  "filesystem": { "denyRead": [], "allowWrite": [], "denyWrite": ["~/.aws"] }
}
```

A top-level `"allow"` is macOS only. The README warns that it stops a command from reaching other hosts, not from writing a file that later runs outside the sandbox, such as a shell startup file.